Three weeks into his commercial prep course, Anselm notices that its subject list does not match the official outline for his exam. He has paid for the course and is unsure which list to trust.

The `bar-prep-questions` skill, in the law-student plugin of Anthropic's claude-for-legal repository, gives a direct answer: "If your prep course and the NCBE outline disagree, go with the NCBE outline and tell your prep course." The NCBE developed the NextGen Bar Exam, and its website carries the exam format for each jurisdiction along with the subject outlines. The skill calls verifying exam format and subject list against the NCBE's current outline "the single most important thing you can get right". Its reason is that studying the wrong subject list is the one mistake the skill cannot undo. Anselm therefore follows the NCBE outline and reports the mismatch to his course.